**One history-trimming function, three outcomes**

A helper that deletes old reasoning before resending a refused Claude request is unnecessary in one case, harmful in another and optional in the third. It is unnecessary with server-side or client-side fallback, which handle the blocks for you. It is harmful on a self-written retry carrying a fallback credit token, where missing blocks fail the match. It is optional on a tokenless retry, though readable blocks should stay for a fallback model that can use them. The blocks in question are the `thinking` and `redacted_thinking` types.